**Who sends the bytes, how often, and in what format**

The bytes of a file uploaded through a Claude connector come from Anthropic's servers, and no file is sent to its destination more than once. The body is normally the raw file, and it has a `Content-Type` only when the MCP server asked for one. A `Content-Length` is always present, as are the headers the server specified. The format switches to `multipart/form-data` when the upload target includes the `form` field of the experimental MCP File Uploads and Downloads extension.